**Q: I've always tacked "cite your sources" onto the end of my RAG prompts. Now that I'm sending search result blocks to the Claude API, what's the best wording for that instruction?**

You don't need the instruction. When your retrieved documents go in as `search_result` blocks with citations enabled, Claude adds a citation on its own wherever its answer uses one of them. The customer's question can be sent as it is, for example "How do I return an order?" What makes the citations appear is the setting on the blocks: each search result needs `"citations": {"enabled": True}` (in Python), because Claude cites a search result only if citations are enabled on it.